**Q: My Managed Agents session threw a `billing_error`. I wrapped it in a retry loop with backoff, but it keeps coming back. How long should I wait?**

Waiting won't clear it. In the Claude API's beta Managed Agents sessions, a `session.error` event whose `error.type` is `billing_error` means your organization or workspace cannot make model requests at all, either because it is out of credits or because it has reached a spend limit. Retrying with the same credentials will not succeed, so take this error out of your backoff loop and resolve the billing state first.

You can find these events by filtering the session's event list:

```
GET /v1/sessions/{session_id}/events?types[]=session.error
```

The error object also includes a human-readable `message` and a `retry_status`.